A marketing manager proposes a label for the company's new launchable app in Claude: "Campaign Planner for Claude: plan, schedule and review every campaign in one place". The developer has to decide whether it can go into the tool definition.

The tool is marked as a global entry point, which lets Claude list the remote connector's MCP App on the Artifacts page. Such a tool should have a `title`, because Claude displays it with the connector's name. The title should use 60 characters or fewer and leave out Claude's name and Anthropic's name. The proposed label fails on both length and naming, so the developer shortens it:

```json
{
  "name": "open_planner",
  "title": "Campaign Planner"
}
```